**How to switch on Claude Design for a Team or Enterprise organization**

**Step 1: Get the design system in place.** A design system captures your organization's brand, typography, color palette, and component patterns. Before opening Claude Design to many people, have an experienced designer build it. This matters more than any other part of the rollout, because Claude Design without a design system returns work that functions but looks generic and does not carry your brand.

**Step 2: Decide which surface your team needs.** Claude Design runs in two places, each with its own switch:

- Conversations and the Artifacts tab, through the Design template.
- Standalone Claude Design at claude.ai/design.

Flipping one switch leaves the other unchanged, so handle each deliberately.

**Step 3: Enable the standalone site if you use it.** Locate the section labeled "Claude Design [standalone]" and switch on its "Enable for your organization" toggle. Enterprise admins can narrow who gets in by assigning custom roles that include the Design capability, which is listed under Artifacts. The same roles let you widen access in stages.

**Step 4: Prepare for the standalone site to close.** Standalone Claude Design at claude.ai/design is being shut down, and users will need to move their design systems into Claude. Open Organization settings > Artifacts beforehand and confirm that both Artifacts and Design systems are on. Enterprise admins should look closely here, since Design systems starts out off on that plan.